Keeping an investigational product usable depends on several written conditions: expiration is checked before dispensing, a prepared product is used immediately or within a stated number of hours, and procedures exist for temperature excursions, meaning breaches of storage conditions. The protocol also states temperature (2-8°C, room temperature 20-25°C and frozen at -20°C are sample ranges), light protection, humidity, location, shelf life, beyond-use dating after reconstitution and supporting stability data. Claude writes these into Section 6.3 under the clinical-trial-protocol skill from Anthropic's anthropics/healthcare repository.